**In a `--bare` run, a file changed on disk after Claude edited it, and Claude wasn't notified. Is something missing in this mode?**

Yes: system reminders, the notes Claude Code would otherwise add alongside your prompts and the tool results. In bare mode Claude gets the prompts and tool results without them.

Your case is one consequence, since nothing tells Claude that a file it edited earlier has since changed on disk. Another is that Claude isn't handed the list of available skills. This holds even for skills in a directory named with `--add-dir`, whose `.claude/skills/` folder bare mode does load.

Older releases behaved differently. Before Claude Code v2.1.286, every `--bare` session sent system reminders.